Observability and evaluation for AI, unified in one platform, is the description of Arize AI. Active observability aimed at agents is the description of Braintrust. A developer who wants either capability for Claude traffic can send OpenTelemetry traces (records of whole requests) from the Claude API or the Anthropic SDK to these two products, since Anthropic lists both among the partners that accept the OpenTelemetry Protocol (OTLP).